Mentions of a webhook, OAuth, sync or an API point to trouble connecting with third-party tools or APIs, the Integration category. A message about a login, a password, SSO or being locked out suggests access, permissions, settings or user management, which is Account. Charge, refund, upgrade and downgrade indicate a payment, subscription, invoice or pricing matter, filed as Billing. Anthropic's customer-support plugin sets out these three mappings in the category taxonomy of its ticket-triage skill.